Before approving a plugin for his company's operations group, a platform engineer named Ravi checks two things about each piece inside it: which chat product it describes, and which tools it asks for.

For the `config-guide` skill in the `claude-tag-troubleshoot` plugin (repository `anthropics/claude-tag-plugins`), both answers are in its `SKILL.md` file. The skill is a guide to configuring @Claude, the agent that responds when tagged in chat, and it says it is currently written for the **Slack** surface.

The tools appear in the frontmatter, the metadata block at the top of the file. The relevant lines are:

```yaml
name: config-guide
allowed-tools: Read
```

`Read` is the only tool listed. The skill is an index that directs Claude to read reference files stored alongside it. Ravi can record it as Slack-oriented for now, with `Read` as its allowed tool.